**Refused starts, run errors and final results of workflow runs**

A refused start and an error in an existing run look like separate problems, yet Claude Managed Agents reports both under one event type. Whether the server turned down the start of a workflow run or has an error to report about a run, the session's events show `workflow_run.error`. Code that wants the outcome of the run has to look elsewhere: the event that marks the end of the run carries `result`, and its type is `workflow_run.status_ended`.